**Missing hook notifications from a background GNU screen window**

A desktop notification from a Claude Code hook can fail to appear after you switch to another window in GNU screen. Escape sequences sent from a window that screen isn't currently displaying never arrive at the terminal application. The fix is to keep the window running Claude Code in the foreground. This condition covers the OSC sequences that a hook hands to Claude Code through the `terminalSequence` field of its JSON output.